**Aiming an agent at a source tree**

Before an agent can analyze a codebase, it has to be placed in the right directory. In the Claude Cookbook notebook that builds a vulnerability detection agent, both the find step and the triage step operate on the same target folder, whose path is held in the variable `TARGET_DIR`. The Python Claude Agent SDK accepts that location through a `ClaudeAgentOptions` field named `cwd`:

```python
find_options = ClaudeAgentOptions(
    cwd=str(TARGET_DIR),
    allowed_tools=["Read", "Grep", "Glob"],
)
```

Assessing any real source tree this way requires authorization from the code owner.